A hypertension researcher will judge her drug by the average fall in systolic blood pressure at 6 months. She wants to know which numbers to have ready when Claude sizes the trial.

An outcome measured as a mean change is a continuous endpoint. For that type, Step 4 of the clinical-trial-protocol skill in Anthropic's life-sciences repository has Claude ask the user for three things:

1. The expected effect size, meaning the mean difference between groups, given as a number.
2. The expected standard deviation.
3. The design, either superiority (better than control, the default) or non-inferiority (not worse than control).

For the first two, the prompt shows suggested values based on similar trials found in the skill's Phase 1, and she confirms or replaces them. The skill's sample wording reads "5 mmHg reduction expected" and "Standard deviation typically 15 mmHg".